**New here. A colleague told me to "turn on default fallbacks" for our `claude-fable-5-2` calls. What do I type in C#, and which models does it apply to?**

Your colleague means server-side refusal fallbacks, where another model can serve a declined request. In the Anthropic C# SDK, make the call through `client.Beta.Messages` and add two properties to its `MessageCreateParams`:

```csharp
Fallbacks = new Default(),
Betas = ["server-side-fallback-2026-07-01"],
```

`new Default()` is the API's `"default"` form. Fallbacks are opt-in, so include both lines by default in code for `claude-fable-5-2`, `claude-fable-5-1`, `claude-opus-5-6`, `claude-opus-5-5`, `claude-opus-5`, `claude-sonnet-5-6` and `claude-sonnet-5-5`. Check your platform first: server-side fallbacks are documented only for the Claude API and Claude Models on Google Cloud (Anthropic managed).